**Sign up for AWS (new)** creates an account inside an AWS organization whose policies AWS manages. One of them, `ManagedAccountResourceControlPolicy`, is a resource control policy (RCP) with the statement `DenyAnyoneOutsideMyOrgAndAWS`, so such an account needs the exception for Anthropic's AWS account to use EFS customer-owned storage (Enterprise Frontier Safeguards, in beta, on Amazon S3). For accounts created another way, ask the team managing your organization's policies whether an RCP denies AWS STS actions to outside principals. If not, change nothing.